Keeping a MongoDB credential out of the agent's context, out of a cloud sandbox's environment and out of any file the agent can read is the aim when connecting MongoDB Atlas to Claude Managed Agents. The Claude Cookbook guide published June 22, 2026 offers three ways to build that data path. The lightest, and the one that holds the secret entirely on the application's side, has the application answer a custom tool call by querying MongoDB itself. The cookbook recommends this host-side custom tool and labels it Path A.